A quarterly review delivered as a slide deck with a supporting spreadsheet is a case for two prebuilt skills in Claude Managed Agents, `pptx` and `xlsx`. Documents and PDFs have `docx` and `pdf`. Both prebuilt skills in the example count toward the limit of 500 skills per session, leaving 498 places for other skills, including custom ones, which are referenced by `skill_id`.